A staff engineer at an online grocer must connect a new inventory supplier to several internal services. The repository already has its own retry helpers and conventions, and he doesn't want generated code that ignores them.

For integrations that span multiple services or need comprehensive error handling across a codebase, Anthropic's article "How to integrate APIs seamlessly" (October 27, 2025) points to Claude Code, an agentic terminal tool. The article says Claude Code does three things here. It analyzes the API specifications. It creates typed clients, the code that calls the API with declared data types, matching the project's patterns. It implements retry mechanisms using the project's existing utilities. Anthropic's stated reason is that initial integration time drops when common failure modes are prevented during implementation rather than discovered in production.